**How many transactions each Tres Finance wallet has**

Transaction volume per wallet is found with this query:

```graphql
query {
  subTransaction(
    groupBy: ["belongsTo"]
    aggregations: [{field: id, function: COUNT, alias: "count"}]
    aggregationLimit: 500
  ) {
    groupedAggregations { groupKey results { alias value } }
  }
}
```

Because the groups are `belongsTo` IDs, they have to be matched against the wallet data to show identifiers and names. Breaking counts down by wallet and asset class uses `groupBy: ["belongsTo", "asset.assetClass.name"]` with a limit of 1000. Both queries are defined in the `tres-erp-rule-suggestions` skill of the TRES Finance plugin for Claude Code.